Some text that takes up room in Claude Opus 5.6's context window, and that counts against a task budget if one is set, never appears as a charge on the bill. Omitting the system prompt doesn't remove that text, and no parameter in the request can switch it off. It is the short note about approximate writing speed that the Claude API adds to the system prompt for Claude Opus 5.6.